Mirela runs a small translation agency and is writing a Model Context Protocol (MCP) server that hands translated paragraphs back to a language model. Her first draft sent bare strings, and she wants to know the proper wrapper for plain prose.

In the MCP schema version 2026-07-28, that wrapper is `TextContent`, which represents text provided to or from an LLM. Two fields are required: `type`, which is always `"text"`, and `text`, a string holding the text content of the message. Two more are optional: `annotations`, an `Annotations` object for the client, and `_meta`, a `MetaObject`.

```json
{
  "type": "text",
  "text": "The translated paragraph goes here.",
  "annotations": { "audience": ["user", "assistant"] }
}
```

Here `audience` describes who the data is intended for. Mirela can drop `annotations` entirely and the object remains valid.